"The customer didn't type this, so whose message is it?" A developer for a piano-tuning service has just fetched open time slots at Claude's request and is unsure where the data belongs in the next Claude API call.

The slots go in a `tool_result` block, the block that carries a tool's output, and that block goes in a user message even though the application produced it. The follow-up request contains three things:

1. The original messages, such as the customer's question about next week.
2. The assistant's response that asked for the tool, with its `tool_use` block.
3. A user message with the `tool_result` block holding the open slots.

The assistant's response stays in the request along with the earlier messages. If Claude answers with `stop_reason: "tool_use"` again, the service runs the requested tools and builds the next request the same way.